**Comparison: doca-aes-gcm and doca-bench in the NVIDIA DOCA plugin**

Among the skills listed for the NVIDIA DOCA plugin in the Claude marketplace are doca-aes-gcm, doca-argp, doca-argus, doca-bare-metal-deployment, doca-bench, and doca-bf3-deployment. Two of them, doca-aes-gcm and doca-bench, both touch AES-GCM, but they approach it for different purposes.

| | doca-aes-gcm | doca-bench |
|---|---|---|
| Purpose | Hands-on DOCA AES-GCM work | Running a benchmark tool to take measurements |
| Names involved | `doca_aes_gcm_task_encrypt` / `_task_decrypt`, `doca_aes_gcm_cap_*` | `doca_bench` |
| Subject range | AES-GCM | AES-GCM and eight other targets |
| Stated condition | A BlueField DPU or ConnectX NIC | DOCA 2.7.0 or newer |

The doca-aes-gcm skill is the one to use when configuring the encrypt and decrypt tasks, `doca_aes_gcm_task_encrypt` / `_task_decrypt`, or when querying `doca_aes_gcm_cap_*`. That work takes place on a BlueField DPU or a ConnectX NIC.

The doca-bench skill runs `doca_bench`, from DOCA 2.7.0 or newer. It can measure four things: throughput, bulk latency, precision latency, or maximum bandwidth. Its nine targets are RDMA, Compress, AES-GCM, SHA, DMA, EC, Ethernet, Comch, and GPUNetIO.

A developer who wants to set up an AES-GCM encrypt task is doing doca-aes-gcm work. The same developer asking what throughput AES-GCM reaches is doing doca-bench work, and the version condition of DOCA 2.7.0 or newer then applies.